**Q: My customer's AWS admin asked, "Where do I get the setup file, and what IDs do I fill in?" This is for an S3 bucket they'll hold under Enterprise Frontier Safeguards. What do I tell her?**

The file comes from the Create in AWS step of the **Connect storage** dialog box, and it's the only one she should run. For an Amazon S3 customer-held bucket under Enterprise Frontier Safeguards (EFS), that step's commands already contain your platform's organization ID and her company's user profile ID, so she doesn't need to enter either.

Warn her away from the CloudFormation template and Terraform file printed in Anthropic's documentation. Those copies are for review only, and a setup made from them fails **Test setup**.